**Annotated script: a next step for each failed run**

The Python SDK code below lists the failed runs of a scheduled deployment in Claude Managed Agents (beta; the SDK sets the `managed-agents-2026-04-01` header for these calls) and prints a hint for each. A deployment launches agent sessions on a cron schedule, and a failed run's `error.type` says why a session wasn't created.

```python
HINTS = {
    "environment_archived_error": "fix or replace the environment, then unpause",
    "vault_archived_error": "fix or replace the vault, then unpause",
    "vault_not_found_error": "fix or replace the vault, then unpause",
    "agent_archived_error": "update agent, update deployment, unpause",
    "session_rate_limited_error": "no retry; next occurrence tries again",
    "session_creation_rejected_error": "if repeated, disable async_tools",
    "unknown_error": "read error.message",
}

for run in client.beta.deployment_runs.list(deployment_id=deployment.id, has_error=True):
    print(run.created_at, run.error.type, HINTS.get(run.error.type, run.error.message))
```

**Environment and vault entries.** These three errors pause the deployment as well as failing the run. Either repair the referenced resource or update the deployment to name a different one, and unpause last.

**`agent_archived_error`.** A subagent was archived and the deployment is paused. The order of repair matters. First update the agent so that the subagent is removed or replaced. Next update the deployment, passing the same agent ID in `agent`, because a deployment holds on to its agent version until such an update moves it to the latest. Then unpause.

**`session_creation_rejected_error`.** The run couldn't have async tools, the option enabled through `async_tools`. No pause follows, so the schedule keeps firing. For repeated failures, update the deployment with `async_tools: {type: "disabled"}`.

**The fallback.** Any type missing from the dictionary prints its `error.message`.